**Spans arrive quickly but metrics lag behind**

Suppose you watch a collector while a Claude Agent SDK task runs, and you see traces and log records appear within seconds while token and cost counters take about a minute. That pattern matches the unmodified behavior of the Claude Code CLI that the SDK launches. Traces (a beta signal) and logs go out every 5 seconds, and metrics go out every 60 seconds. These two numbers are the CLI's default OpenTelemetry export intervals.